The `workflow_run.` prefix marks the Claude Managed Agents events that concern dynamic workflow runs, and the group as a whole is written `workflow_run.*`. A dynamic workflow run is background work in which an agent runs many agents in phases, for jobs such as hundreds of documents or many sources. An event whose name has this form relates to such a run.